**Fixing "not cached at" for a renamed Claude Code plugin**

The error `Plugin "<name>" not cached at <path>` can appear for users of a Claude Code marketplace plugin whose name the maintainer has changed. The remedy happens on the user's side, within a Claude Code session rather than in the shell. Anyone who hits the message for a renamed plugin should type `/reload-plugins` in their session.